**I asked Cowork for a briefing and got questions back instead. Did I write the prompt wrong?**

No, that is expected behavior. After your first prompt in Cowork, the workspace in Claude that connects to your tools, Claude may ask for details before starting. Typical questions cover which channels matter most to you, what timeframe the briefing should span, and how you want it formatted. Claude then builds a plan, which you can review in the sidebar. These steps help it run more independently afterward and deliver something closer to finished, so answer the questions and look over the plan.